**Q: Need to sort a huge pile of incoming messages into categories. Which Claude model?**

Start with Claude Haiku. It's the fastest and lowest-cost of Anthropic's model tiers, and it suits high-volume, low-complexity work such as classification, extraction and routing. Sorting messages into categories is classification. The current model is Claude Haiku 4.5, and its ID for the Claude API's `model` parameter is `claude-haiku-4-5`.

Keep in mind that Haiku is optimized for speed and cost efficiency rather than maximum intelligence. Run 20 or 30 of your real messages through Haiku 4.5 and score the results. If the labels are good enough to ship, you're done. If they aren't, step up to Claude Sonnet 5.